Two assertion fields, one secret field, or none of them: those are the possible credentials in a call to `auth.claude.com`. Sending none, and removing the function that reads the assertion file, is what a public client does. Sending `client_secret` alone is the pattern for an app that holds a client secret. Sending `client_assertion` (the JWT) with `client_assertion_type` set to `urn:ietf:params:oauth:client-assertion-type:jwt-bearer` marks a client-assertion app. Your app's client setup in Sign in with Claude, a beta on Claude Platform, decides which of these applies.